**Code review question: my teammate lists all the Claude models in C# and filters until he hits `claude-opus-5-6`. Is there anything more direct?**

There is. The Models API in the Anthropic C# SDK has a lookup for a single model, `client.Models.Retrieve`. It takes the model ID as a string, and you await the result:

```csharp
var one = await client.Models.Retrieve("claude-opus-5-6");
```

That one line replaces the listing and the filter. `client.Models.List()` fits the case where you want to see all available models, while `Retrieve` fits the case where the ID is already known. Both methods hang off the `Models` property of an `AnthropicClient`, which is `client` in this example.